**Fast mode's place among Claude API latency tradeoffs**

Fast mode, turned on through the `speed` field of a Claude API request, produces output faster and charges more for it. The model that serves the request is the same one that would serve it at standard speed, so no capability is given up. The tradeoff latency levers (fast mode, effort, model choice, turning thinking off, and limits on the longest task) each exchange dollars, capability or answers for seconds. Fast mode is ranked first among them because its price is paid in dollars. It still has to be measured on the real workload.